Auditing which workloads acted under which identity on the Claude API is simpler when every workload authenticates as something with a name. A workspace API key is a credential in its own right. The alternative keeps the identity separate from the credentials it holds, so each workload acts as a named principal in the Anthropic organization. That principal is the service account (`svac_...`).